**Code execution tool, bash tool and text editor tool at a glance**

The code execution tool gives Claude a sandboxed container in which it can run Python and Bash code. The bash tool works through requests: Claude asks for shell commands, and they run in a bash session that retains its state from one command to the next. The text editor tool, whose definition comes from Anthropic, lets Claude view, create and edit text files. All three are features of the Claude Messages API.